A graduate student has just set up a new laptop. She added a plugin so Claude could work with her structural models, but she has not yet put the modeling software on this machine. She asks whether the plugin is enough by itself.

It is not. The OpenSTAAD MCP Server, the connector from Bentley Systems that lets Claude interact with STAAD.Pro models, has a prerequisite with two parts: STAAD.Pro must be installed locally, and it must be running. An installed copy that is closed does not meet the requirement, and neither does the plugin alone.

Since she doesn't have the software on the laptop, her first step is to download STAAD.Pro from Bentley at www.bentley.com/software/staad. After installing it, she starts STAAD.Pro and leaves it running while using the server with Claude.